`TraceContextTextMapPropagator`, imported from `opentelemetry.trace.propagation.tracecontext`, lets a Python client other than the Anthropic SDK link Claude API spans to its traces. Its `inject` method writes the current span's trace context into the request headers, here before a beta Managed Agents request that sends a user message:

```python
import os
import httpx2
from opentelemetry.trace.propagation.tracecontext import TraceContextTextMapPropagator

headers = {
    "x-api-key": os.environ["ANTHROPIC_API_KEY"],
    "anthropic-version": "2026-10-21",
    "anthropic-beta": "managed-agents-2026-04-01",
    "content-type": "application/json",
}
TraceContextTextMapPropagator().inject(headers)

httpx2.post(
    f"https://api.anthropic.com/v1/sessions/{os.environ['SESSION_ID']}/events",
    headers=headers,
    json={
        "events": [
            {
                "type": "user.message",
                "content": [{"type": "text", "text": "Summarize the open issues"}],
            },
        ],
    },
)
```